**Q: Got a 400 on my retry after a Claude refusal, and the message never mentions the token. Is the token bad?**

The wording says it isn't a token error. In fallback credit, the Claude Platform beta (`fallback-credit-2026-07-01`) that lets a retry redeem a token from a refused request, every token error message begins with this prefix:

```text
fallback_credit_token:
```

A 400 that lacks the prefix comes from the fallback model's own validation of your request.

The status code can't separate the two, since token errors are normally 400 `invalid_request_error` responses as well. One exception is `fallback_credit_token: redemption temporarily unavailable`, which arrives as a 529 `overloaded_error`.